**Q: I'm new to the Anthropic Ruby SDK. Which releases added Claude Haiku 5.5 and the Fable and Mythos 5.2 models, and what are the exact names?**

They were added in two different releases. Version 1.77.0 of the Anthropic Ruby SDK, dated 2026-10-07, added `claude-haiku-5-5`. That release also introduced typed tool calls for the computer and browser toolsets.

Version 2.7.0, dated 2026-11-09, added the other two: `claude-fable-5-2` and `claude-mythos-5-2`. If you are coming from a 1.x release, note that reaching 2.7.0 means crossing 2.0.0 (2026-10-21), whose support for API version `2026-10-21` was marked as a breaking change.